Some Model Context Protocol servers generate skill content dynamically and have no stable digests to publish. Their authors should plan for refusals, since a host application is free to decline a skill that lacks content integrity and cannot be content-bound. Leaving the file list out would make the entry malformed. SEP-2640, the Final Skills Extension proposal created 2026-04-23, instead requires the server to state the situation openly with `"resources": "dynamic"`.